**The share stopped working, but the log shows nothing**

Ivan keeps a spreadsheet of Claude artifacts that run a colleague's connector for viewers. He removes a row only when the Compliance API feed (`GET /v1/compliance/activities`) shows `claude_artifact_connector_share_revoked`. Several listed shares turn out to be dead.

That activity does not cover every ending. A share of a connector (MCP server) on an artifact can stop working, for a time or for good, with no revocation record. Examples include:

- The artifact is deleted (see `claude_published_artifact_deleted`).
- The member removes the connector, or their account is removed.
- The sharing member has not opened the artifact for a long time.
- The sharing member no longer has direct access to the artifact.
- An administrator turns Live sharing off.

Ivan relabels the sheet "no revocation recorded" and also watches for artifact deletions.